Whatever is still visible in Slack gets read again when Claude begins a new session, so a message that a Claude Enterprise organization's AI security server denied through Inference hooks has to be dealt with first. The Claude Tag user edits it, or deletes it in the case of a reply. Only afterward do they post the restart command, with nothing else in the message, in the place where Claude was answering: the thread or the top level of the channel. That command is `@Claude !restart`.